Hannah, an IT administrator at a logistics company, wanted every engineer to see a ready-made connection in Claude Desktop that launches a remote machine through the company's own tool. She delivered the configuration through server-managed settings, and nothing appeared in anyone's environment selector.

The key she used, `sshHostCommands`, defines SSH connections whose host is printed by a command, and Desktop ignores it in server-managed settings. Its scope is user or managed. For a company-wide rollout, Hannah has to put it on the computer itself, because Desktop reads managed entries from one managed settings file or MDM policy there. An individual engineer can instead add it to their user settings in `~/.claude/settings.json`.

The key is unset by default, and only the desktop app reads it. It needs Claude Desktop v3.6556.0 or later on macOS or Linux, or v4.16336.0 or later on Windows, signed in with a Claude account.